Speakers, producers, and reviewers are the three roles that receive role-based controls in one macOS scenario for the Zoom Video SDK. The same scenario pairs remote collaboration with high-quality video previews on the desktop. Its name is creative studio review rooms, and it comes from the high-level scenarios reference of the partner-built Zoom plugin for Claude in anthropics/knowledge-work-plugins.